**Closed enum for partial block types: good idea?**

*Modeling Claude API responses in a typed client, Resumable Messages beta. Also, do these objects belong in my history model?*

Leave the enum open, because new types can be added. A paused response describes its unfinished block in `incomplete_content`, and each item's type is `incomplete_` followed by the block's type. The types are:

- `incomplete_text`
- `incomplete_thinking`
- `incomplete_connector_text`
- `incomplete_tool_use`
- `incomplete_server_tool_use`
- `incomplete_mcp_tool_use`

Give your model a fallback case for names outside this list. On the second question, keep these objects away from the history that you send to the API. They are for information only, you can ignore them when you resume, and they must not go back in `messages`.